The working demo of a new Model Context Protocol (MCP) feature is finished, and Noor, who sponsors the proposal, is about to mark it done. Her old checklist has one item: confirm progress on the reference implementation.

That item comes from SEP-1850, which makes the sponsor responsible for tracking reference implementation progress before marking a SEP `Final`. SEP-2484 (created 2026-03-27, status Final) extends the duty. For Standards Track SEPs in scope, meaning those that introduce or modify observable protocol behavior, the sponsor also confirms one of two things. Either a conformance scenario tagged with the SEP number is merged with a complete traceability file, the `sep-NNNN.yaml` mapping of requirements to checks or exclusions, or an exemption is documented in the SEP. Noor adds that check before changing the status.